When Claude is missing from a user's Apple Watch, the fix is found on the iPhone. Anthropic's guidance is one sentence: "If Claude doesn't appear on your watch, install it from the Watch app on your iPhone." The iPhone's Watch app is therefore the place to install Claude for Apple Watch, the app for talking with Claude from the wrist.